Paying 46% more for about half a point is what the last step up to max effort amounted to in one Anthropic measurement, and the half point fell within the benchmark's run-to-run noise, so the extra spend brought no measurable gain. Across the whole range the score rose from about 53% at low effort (about $0.30 per question) to about 61% at max effort (about $2.23). These figures are for Claude Fable 5.1 on Humanity's Last Exam, run without tools.